New AI-powered client services, educational resources for clients implementing AI on their own, and wider AI literacy programs for every team were under way at TRY when Anthropic published its case study. Further ahead, the Norwegian advertising group pictured custom agents for specialized workflows and multimodal applications, meaning ones that span text, image and potentially audio. It also envisioned connecting Claude, which it uses through Claude Enterprise, more deeply with other tools and platforms.